**Commit message format for the Claude Cookbooks?**

The anthropics/claude-cookbooks repository uses conventional commits, written as `<type>(<scope>): <subject>`. There are eight types: `feat` for a new feature, `fix` for a bug fix, `docs` for documentation, `style` for formatting, `refactor` for code restructuring, `test` for tests, `chore` for maintenance and `ci` for CI/CD changes. The scope in parentheses follows the type, and the subject comes after the colon. The contributing guide gives these examples:

```bash
git commit -m "feat(skills): add text-to-sql notebook"
git commit -m "fix(api): use environment variable for API key"
git commit -m "docs(readme): update installation instructions"
```